Three page tools, `pages_discovery`, `pages_detail` and `pages_trends`, belong to a Claude marketplace plugin for analyzing brand presence and sentiment in AI. They sit in the same tool list as these five names:

- `ai_brand_insights`
- `ai_citation_insights`
- `keyword_insights`
- `tracked_configs`
- `ai_query_fan_out_insights`

All eight are tools of the Conductor MCP server, which users can add to Claude from its listing on claude.com.